**Checking the caller before a Claude Code mod denies an event**

A hook that refuses every mods API event it sees can end up blocking more than other installed mods. Claude Code itself triggers some of these events through its own actions, and built-in mods trigger them through their own calls. Actions of Claude Code carry the plugin value `engine` and the tier value `core`. Both values sit on the hook's `next` argument, at `next.origin.plugin` and `next.origin.tier`, so inspect `next.origin` first and decide on the refusal afterward.